A broken policy check in Claude Code shouldn't take down built-in mods or the mods an organization lists. The fail-closed `.catch` handler on a policy mod's `plugin.register` hook, which runs after the check throws, avoids that by applying its blocking logic to user mods only. Mods in the `prepend`, `append` and `builtin` tiers are passed on unchanged before any refusal is considered. The line that does this opens the handler and compares the event's `e.tier` field:

```javascript
if (e.tier !== 'user') return next(e)
```